An open-source license-checking agent can clone projects from GitHub with a shell command, yet it cannot open a project's page with its page-reading tool. The mismatch puzzles the developer, who expected one permission to cover both.

Here the Claude Managed Agents (beta) cloud environment uses `limited` networking with `allow_package_managers` set to `true`, which opens the package manager hosts, `github.com` among them, to code in the sandbox. That setting adds no hosts for web search or web fetch. Neither does `allow_mcp_servers`, so turning it on would change nothing for the web tools.

For `web_fetch` to have a host in a `limited` environment, list that host in `allowed_hosts`, knowing that it is then open to sandbox code for any request. Also give each web tool an `allowed_domains` allowlist: only the needed sites on `web_fetch`, and the sites you want results from on `web_search`.